**Q: I restart my dev server constantly while editing. I'm assuming the Chat SDK × Managed Agents quickstart won't lose my conversations when I do that, right?**

A: Right. The quickstart keeps its state in the Managed Agents sessions API, so restarting `npm run dev` costs nothing: the sidebar and every transcript come back.

There is one exception, which is a turn in flight at the moment of the restart. During a research turn the server holds a response open to the browser, and that held response dies with the process, so the browser shows a network error. The research itself is not lost, because the session finishes the turn server-side anyway. Reopen the chat from the sidebar and the replies are there.